**CallMeMCP Phone: what's included?**

Two items, whose names differ only in the capital letter. The first, Callmemcp, connects to callmemcp.com, where the plugin's MCP is hosted. The second, callmemcp, uses the callmemcp MCP tools to call or text the user's own phone through CallMeMCP when the user asks for it. Those are the two entries under "What's included" on the Claude marketplace listing for CallMeMCP Phone, a plugin made by Serdar Oztetik. The listing also notes that the plugin contains no code and needs the /call-me app from callmemcp.com.